`cma-trusted-ca` is the ConfigMap you create so that self-hosted Claude Managed Agents on Kubernetes trusts your own certificate authority, provided `server.trustedCA.configMapName` has no value yet:

```bash
kubectl -n cma-server create configmap cma-trusted-ca --from-file=ca.pem
```

Set `server.trustedCA.configMapName` to `cma-trusted-ca` next, then restart the server. If the value already names a ConfigMap, add your certificate to the `ca.pem` in that one, because other connections can use it.